Nadia's dashboard stopped receiving anything from her Claude Code sessions right after she edited the script that supplies credentials for telemetry export. The script now prints the bare token on one line.

That script is Claude Code's `otelHeadersHelper`, configured in `.claude/settings.json` and used with the `http/protobuf` and `http/json` protocols. Its output has to be valid JSON whose string key-value pairs represent HTTP headers, and a bare token doesn't qualify. A correct script returning two headers looks like this:

```bash
#!/bin/bash
echo "{\"Authorization\": \"Bearer $(get-token.sh)\", \"X-API-Key\": \"$(get-api-key.sh)\"}"
```

When the helper fails, or prints output that breaks these rules, the telemetry backend gets nothing from the session until the helper works again. That explains Nadia's empty dashboard. The `otelHeadersHelper failed` warning is where she should look to find the cause and fix it.